Pod restarts in a Kubernetes deployment of self-hosted Claude Managed Agents can trace back to a connection limit that is set too low. When event streams and worker polls fill the limit, a health probe has to wait like any other new connection, until a slot frees up or the client abandons the attempt. The kubelet restarts the pod if its probes wait too long. Check `server.max_connections` (`CMA_SERVER__MAX_CONNECTIONS`) in that case; its default, `0`, imposes no limit.